**The `completions` capability in MCP servers**

`completions` is a capability that a Model Context Protocol (MCP) server declares when it can suggest values for the parameters of a resource template, which is a parameterized URI such as `weather://forecast/{city}/{date}`. The suggestions travel through the `completion/complete` method. A user who types "Par" for `city` in that weather template might be offered "Paris" or "Park City". In `travel://flights/{origin}/{destination}`, entering "JF" for `origin` might bring up "JFK". These suggestions let users find valid values without knowing the exact format that the server expects.